A theater's box-office tooling developer hands Cowork a seating spreadsheet and a request, and the request is refused. Two ways forward are in view: restart or edit. He wants to know which one changes anything before he spends time on either.

The refusal is a deny verdict from Inference hooks, the Claude Enterprise feature that has an organization's AI security server check governed requests before inference. To continue, the denied content has to leave what Cowork sends next.

**Restart from here** can't do that, because it resends the whole message unchanged. Editing is possible when the denied message is his latest one, and it helps if the problem lies in the text he typed. The edit resends attached files, though, so a problem inside the spreadsheet comes back with it. For content in a file or an earlier message, he selects **New task**.